How much cached conversation is lost when a piece of Claude's earlier reasoning leaves the context? On the Claude API, the messages miss the prompt cache starting at the thinking block that was dropped or cleared, and the cached tools and system prompt are unaffected. One mode makes strips and drops potentially more costly, since it places thinking blocks in between tool calls. That mode is interleaved thinking.